`effort` and `task_budget` both live inside `output_config` in a Claude API request, and one request can set the two together. The effort parameter governs how thoroughly Claude reasons about each step. The task budget, a beta feature that needs the header `task-budgets-2026-03-13`, is an advisory cap on the total work across an agentic loop. In the Python SDK, with a supported model such as claude-opus-5-6, the pair looks like this:

```python
output_config={
    "effort": "high",
    "task_budget": {"type": "tokens", "total": 64000},
}
```